Ravi inherited some Salesforce code that keeps hitting governor limits. He needs to read the logs, try a snippet against the org, and then rewrite a class.

The Salesforce Development plugin for Claude Code includes an Apex skill for each step. For the logs, `platform-apex-logs-debug` does Salesforce debug log analysis and troubleshooting with 100-point scoring; it triggers when a user analyzes debug logs, hits governor limits, reads stack traces or touches `.log` files from Salesforce orgs. For the experiment, `platform-apex-anonymous-run` runs anonymous Apex, from a `.apex` file or a pasted snippet, against the connected org, captures the debug log and surfaces errors. Ravi can trigger it by saying "run this anonymous apex". For the rewrite, `platform-apex-generate` is the primary Apex authoring skill for class generation, refactoring and review, and it is set to activate when a user mentions Apex, `.cls` or triggers.